**Worked example: a weekly status agent in Gumloop**

Suppose an operations team wants an agent that produces a weekly status summary. The steps below map that hypothetical task onto the features that Gumloop, an AI agent platform, describes in its Claude Marketplace listing.

**Step 1: Make the agent as a group.** Two colleagues build the agent, test it and publish it, because Gumloop supports doing all three collaboratively. Teams share agents, skills and knowledge across the company, so the pair can improve their agent together with shared knowledge and skills.

**Step 2: Decide when it runs.** Gumloop agents can run in the cloud in two ways: on a schedule, or when something happens in the user's apps. A weekly summary suits a schedule. The team can also bring the agent into its team chats and channels.

**Step 3: Choose a form for the output.** The Artifacts feature turns agent output into versioned files, live dashboards and interactive tools. The team might keep the written summary as a versioned file and present the figures as a live dashboard.

**Step 4: Judge the results.** Each weekly execution is a run. Users can score runs against standards that they set themselves, so this team writes down what a good summary must contain and scores the runs against it. According to Gumloop's listing, agents also review their runs and improve how they work, a feature that it calls self improvement.